**Q: I picked the wrong model for half the requests in a Claude Message Batch that's already processing. How do I swap it?**

You can't change it in place. A batch sent to the Message Batches API, Claude's asynchronous bulk interface for Messages requests, cannot be modified after submission. Cancel it and create a new batch with the right model. In Python:

```python
import anthropic

client = anthropic.Anthropic()
message_batch = client.messages.batches.cancel("msgbatch_01HkcTjaV5uDC8jWR4ZsDV8d")
print(message_batch)
```

Cancellation might not take effect immediately. The batch's `processing_status` first shows `canceling`, and you can poll until it reaches `ended`. Requests that were processed before the cancellation might leave partial results, so look at those before you decide what the replacement batch should contain.